An IT lead at a school district, Darnell, is configuring an agent and would like its tools switched off as the starting point, set once for the whole group of tools. Anthropic's beta Managed Agents API provides `BetaManagedAgentsAgentToolsetDefaultConfigParams` for this: it is the default configuration for all tools in a toolset.

The object has two optional fields, `enabled` and `permission_policy`, and each may also be null. The `enabled` boolean controls whether tools are enabled and available to Claude by default. If Darnell does not specify it, it defaults to true, so leaving it out would give Claude the tools. To get the opposite starting point, he sets it explicitly:

```json
{
  "enabled": false
}
```

The other field, `permission_policy`, sets the default for whether tool calls are auto-approved or require confirmation.